A change to the Model Context Protocol (MCP) specification cannot be finalized by the Core Primitives Working Group alone. Once the group reaches consensus, the change goes up for a further approval, and if it is breaking or fundamental rather than additive, wider review is needed as well. Nor can the group widen its own scope unilaterally. In each case the approval comes from the Core Maintainers.